**Snowflake VARIANT access in sql-queries**

VARIANT is the Snowflake type for semi-structured data, and the sql-queries skill (Data Analyst plugin, anthropics/knowledge-work-plugins) shows how to read it. Colon paths reach a field and `::` casts the value; `PARSE_JSON` and `GET_PATH` are also listed. `LATERAL FLATTEN` expands a nested array into rows, after which each field is read from `item.value`.

```sql
data:customer:name::STRING
data:items[0]:price::NUMBER
PARSE_JSON('{"key": "value"}')
GET_PATH(variant_col, 'path.to.key')

SELECT
    t.id,
    item.value:name::STRING as item_name,
    item.value:qty::NUMBER as quantity
FROM my_table t,
LATERAL FLATTEN(input => t.data:items) item
```